**Q: Tempted to delete the `aws:SourceArn` condition so my key finally attaches to a second workspace on Claude Platform on AWS. Safe?**

Don't remove that condition. When a customer-managed encryption key (CMEK) won't attach because the key policy leaves out the workspace, the fix depends on how the policy is written.

If the policy lists workspaces, add the second workspace to each list, not only the first one you find. If the policy doesn't list workspaces, check that the `aws:SourceArn` condition matches this workspace's ARN.

To see which kind of policy you have, print it:

```bash
aws kms get-key-policy \
  --region <REGION> \
  --key-id <KEY_ARN> \
  --policy-name default
```

Once the policy covers the workspace, attach the key again.